Marguerite, a technical writer who dabbles in scripting, has a row of session details under her Claude Code prompt, all in one flat color. She wants the model name and the cost to stand out.

Scripts for the Claude Code status line, the bar that shows whatever a configured script prints, add color with ANSI escape codes, which are character sequences that terminals read as color changes. The multi-line example uses `\033[36m` for cyan, `\033[32m` for green, `\033[33m` for yellow, `\033[31m` for red and `\033[0m` to reset to the default.

The Bash version prints them with `echo -e`:

```bash
input=$(cat)
MODEL=$(echo "$input" | jq -r '.model.display_name')
CYAN='\033[36m'; RESET='\033[0m'
echo -e "${CYAN}[$MODEL]${RESET}"
```

The Node.js version writes the same codes with the `\x1b` prefix:

```javascript
const CYAN = '\x1b[36m', GREEN = '\x1b[32m', YELLOW = '\x1b[33m', RED = '\x1b[31m', RESET = '\x1b[0m';
```